**Q: If I never set a URL, which host does `ClaudeLanguageModel` call? And can I change it?**

The default `baseURL` is `https://api.anthropic.com`, and you can override it by passing `baseURL` to the initializer. `ClaudeLanguageModel` is the entry point of Claude for Foundation Models, the beta Swift package that brings Claude to Apple's Foundation Models framework. Besides `name` (the model) and `auth` (the credential), its initializer takes `baseURL`, `timeout` and `serverTools`, the last of which is for server-side tools such as web search and code execution. A minimal call leaves those three out, with `auth` standing for your credential:

```swift
let model = ClaudeLanguageModel(name: .sonnet5, auth: auth)
```

Pass the result to `LanguageModelSession` to start using it.